In silico binding scores comparable to those of an earlier campaign, one that could draw on sub-agents and about 100 times as many GPU hours, were reported for a much smaller setup. A single Claude model had no sub-agents, one NVIDIA H200 and 24 hours of wall time, plus accelerated tool builds, a reference sheet for the installed tools and a prompt of about 1,100 words. The scores came from predictors and were not laboratory results. The Binder Gauntlet guide attributes this test to Anthropic's September 2026 research post at `https://www.anthropic.com/research/claude-uplifts-biomolecular-modeling`.